British Columbia Investment Management Corporation (BCI) is, in Anthropic's description, one of Canada's leading institutional investors. BCI uses Claude's Financial Analysis Solution. In an on-demand webinar held with Anthropic, it supplied real-world use cases, and the session covered examples of BCI's implementation and use of AI in its investment processes. Ben Letalik, BCI's Senior Director, Digital Transformation & Innovation, was the featured speaker from the company.